**Registering commands from core and extension folders**

To declare commands that are spread across a `core/` folder and several extension folders, a Claude Code plugin names each directory in the `"commands"` array of `plugin.json`. The core entry is `"./core/commands"`, and every extension adds its own path:

```json
{
  "commands": [
    "./core/commands",
    "./extensions/extension-a/commands",
    "./extensions/extension-b/commands"
  ]
}
```

According to the plugin-structure skill in the plugin-dev plugin of anthropics/claude-plugins-official, this is the manifest for the "Plugin Within Plugin" pattern.